Before translating a file in a language migration, an implementer needs to look up decisions already made about places where the target language requires what the old one left in developers' heads. Anthropic's Claude Code Migration Kit serves that lookup with a greppable table instead of a document read start to finish. Seven fields describe each site, one row apiece: file, symbol, source construct, classification, answer (target translation), evidence and status. This flat table is the gap inventory.